**Q: Say I've got a Kolena Agent defined already. Which tools in the Claude connector would I look at for uploading documents and checking runs and their results?**

Five tools in the Kolena connector for Claude work with documents and runs. On the upload side there is `kolena_create_upload_target`. Three tools concern looking up runs and their output: `kolena_list_runs`, `kolena_get_run` and `kolena_list_run_results`. The fifth, `kolena_download_run_documents`, is named for downloading a run's documents. They belong to the connector's set of 20 tools and sit beside those for managing Kolena Agents, the codified document reviews that, according to Kolena's listing in the Claude marketplace, apply the same rules to every lease, invoice or filing that arrives afterwards.